Which request puts the conversation on the server in the first place? It is the one that still sends everything: all messages so far, together with `system` and `tools`. The Claude Messages API files that conversation and Claude's answer to it under the `id` of the response. To ask for this, send the beta header `message-threads-2026-08-12` and add one field to the body, which creates a message thread:

```json
"thread": {"type": "create"}
```